The Argo CD Application of a Claude Enterprise MCP tunnel install is deleted to finish stopping the tunnel stack, and only after the pods are gone. Turn off automated sync first, then run the Helm scale and wait commands with `helm uninstall` and the `&&` before it left out:

```bash
kubectl -n mcp-tunnel scale deployment/mcp-tunnel --replicas=0
kubectl -n mcp-tunnel wait --for=delete pod --timeout=330s \
  -l app.kubernetes.io/instance=mcp-tunnel,app.kubernetes.io/component=gateway
```

Wherever Argo CD has no removal instructions of its own, the Helm instructions apply.